**Storing `sub` from a Claude sign-in**

`sub` identifies a person's Claude account inside a single OAuth app that uses signing in with Claude, a Beta Service. The value in the ID token stays stable for that app. It is pairwise, meaning each app gets a different `sub` for the same account, even apps owned by the same developer. Handle it as an opaque string: case-sensitive, up to 255 ASCII characters long, and never parsed for meaning.